**Am I right that Claude's Print.com connector shows everything my Print.com account can get, down to all the options? I'd also like something to start from, since I'm new to ordering print.**

Yes on both counts. With the Print.com connector for Claude you can browse every product available to your Print.com account and open the details of each one. Those details include the complete set of configuration options for each SKU, meaning each individual catalogue item. For a starting point, the connector offers ready-made presets, which Print.com suggests exploring alongside the catalogue to discover what is possible and find the right place to begin your project.